**Q: I can't remember whether our Helm MCP tunnel was set up manually or with programmatic access. Do I need to find out before deleting its credentials?**

You don't, because one command handles both setup flows at teardown:

```bash
kubectl -n mcp-tunnel delete secret \
  mcp-tunnel mcp-tunnel-token mcp-tunnel-cert \
  --ignore-not-found
```

If programmatic access was used, the setup component created a single Secret named after the release, which is `mcp-tunnel` here. Otherwise someone created `mcp-tunnel-token` and `mcp-tunnel-cert` by hand. The command lists all three names and deletes whichever apply.

Run it as the third and final teardown step for MCP tunnels on Claude Platform (research preview), after `helm uninstall mcp-tunnel -n mcp-tunnel` and after archiving the tunnel from the **MCP tunnels** list in the Claude Console. Claude Enterprise has its own removal steps.